A computer science student named Tomás is writing the build file for a Linux video-chat window as a course project. The interface, video and sound libraries are already installed, but he does not know how to make his build system locate them.

His app uses GTK and the Zoom Video SDK, a case described in the SDK wrappers guide of the Zoom plugin in Anthropic's knowledge-work-plugins repository. That guide's CMakeLists.txt finds the libraries through pkg-config. It first requires the PkgConfig package, then checks for three modules:

```cmake
find_package(PkgConfig REQUIRED)
pkg_check_modules(GTKMM REQUIRED gtkmm-3.0)
pkg_check_modules(SDL2 REQUIRED sdl2)
pkg_check_modules(ALSA REQUIRED alsa)
```

All four lines are marked `REQUIRED`. The modules are `gtkmm-3.0` for the C++ GTK interface, `sdl2` for video rendering and `alsa` for audio. The prefixes `GTKMM`, `SDL2` and `ALSA` match the variables that the guide later links with: `${GTKMM_LIBRARIES}`, `${SDL2_LIBRARIES}` and `${ALSA_LIBRARIES}`.